A Privacy Impact Assessment (PIA) can approve something that the privacy policy does not yet mention. To catch that, six things are pulled from each PIA: data categories processed, purposes, third parties or subprocessors, retention periods, implications for user rights, and conditions on the processing. Whatever is absent from the current policy commitments is flagged. The extraction happens in sweep mode of the policy-monitor skill, which belongs to the privacy-legal plugin in Anthropic's claude-for-legal repository.